**Can message threads or JSON schemas stop server-side fallback from happening?**

*Chatty question, sorry! Our Claude API app has the server-side fallback beta on. Plain requests fall back nicely, but the ones on message threads, and a few using structured outputs, end in refusals. Coincidence?*

Probably not, as both features can affect it. Server-side fallback (beta `server-side-fallback-2026-07-01`) retries a refused request on another model, but for a request on a message thread the API might skip a fallback model. To reach a model that was skipped, send the whole conversation in a request that doesn't use a thread.

Schemas are a separate limit. Some requests that carry one, through structured outputs or strict tool use, get no fallback. This applies to particular cases, not to every request with a schema.